The consolidated dataset in the claude-for-manufacturing plugin is not authoritative for a value as recorded, as opposed to a value as normalized. Its contract gives the reasons: the normalization ladder rewrites keys, and a joined view may have moved a row into a mismatch class. A computed control chart, however, needs the measurement the way the gage wrote it. Two skills, `root-cause-capa` and `ncr-writeup`, read the raw quality export to get values in that recorded form.